The advisor tool, a beta feature of the Claude API, works with a fixed list of advisor models when the request runs on Claude Sonnet 5.6:

* Claude Mythos 5.2, Claude Mythos 5.1, Claude Mythos 5
* Claude Fable 5.2, Claude Fable 5.1, Claude Fable 5
* Claude Opus 5.6, Claude Opus 5.5, Claude Opus 5
* Claude Sonnet 5.6 itself

Naming a model outside this list, for instance Claude Opus 4.8 or Claude Sonnet 5.5, produces a 400 error.